# Design note: storing conversation history for Claude Mythos 5.2 and Claude Fable 5.2

This note covers an application that assembles the Messages API `messages` array itself and saves conversations for later use. Both models return `thinking` blocks, which hold the model's reasoning, and those blocks depend on the content before them.

**Decision 1: history is append-only.** On Claude Fable 5.2, three client actions invalidate the thinking blocks that follow the changed content: editing an earlier message, rebuilding `system` or `tools`, and compacting the conversation on the client. A request that returns an invalid block fails with a 400 error. With `prefix_mismatch_behavior` set to `"drop_block"`, the API removes the block instead. The rule holds for Claude Mythos 5.2 as well. The application therefore only adds to the end of the history, which has the further benefit of keeping the prompt cache warm.

**Decision 2: the message builder is tested before launch.** When moving from `claude-mythos-5`, the application's sessions are tested against `claude-mythos-5-2`, and each `prefix_binding_mismatch` entry that appears gets fixed.

**Decision 3: thinking blocks are stored exactly as received.** Claude Mythos 5.2 blocks go back to the API unmodified on every turn. Empty blocks are included, so no cleanup step may filter them out.

**Decision 4: each record notes its originating account.** The API drops Claude Mythos 5.2 thinking blocks that a different account produced. A replay job sends each stored conversation through the account that created it, or through an account linked to that one.